In Anthropic's claude-for-legal repository, the law-student plugin's `/case-brief` skill adjusts how detailed a brief is according to where the student stands in law school. It gives two cases. A 1L (first-year student) who is still learning to read cases gets fuller briefs. A 3L (third-year student) who is doing bar prep gets rules only, the rule being the portable takeaway from a case that a student would put in an outline.